**Q: Cardputer-Adv logs. How do I watch them?**

Use `tail_serial.py`, one of the dev loop scripts in `buddy/scripts/` of the local `build-with-claude` clone. The cardputer-buddy skill, from the cwc-makers plugin in Anthropic's claude-plugins-official repository, gives this command for watching device logs:

```bash
python3 buddy/scripts/tail_serial.py --port <PORT>
```

Fill in `<PORT>` with the port that `detect.py` reported on its last run, for example `/dev/ttyACM0`. Watching serial logs is among the skill's stated uses once the device has been provisioned with m5-onboard, and "tail the device" is one of its listed trigger phrases. The same directory also holds `push.py` for sending files and `repl_run.py` for one-shot REPL commands.